**Telemetry destination workspace-list activity types**

`platform_telemetry_destination_workspace_added` and `platform_telemetry_destination_workspace_removed` are activity types in `GET /v1/compliance/activities` (Claude Compliance API). Their effect depends on the type of the destination's workspace list. For the added event, an "include" list means the destination starts receiving that workspace's spans, while an "exclude" list means it stops. The removed event is caused by a list change or by deleting the destination. With "include", the destination stops receiving the spans; with "exclude", it receives them again unless the destination was deleted.